Mei is a freelance bookkeeper who tells prospective clients that she has trained in using AI for small business work. Her plan was to take a screenshot of her final score and attach it to emails, though she knows that a screenshot proves little.

The Claude Academy course she is taking, AI Fluency for Small Businesses, provides better proof. Once a learner passes its final quiz, a completion badge is added to the learner's account. From that account, Mei can view the badge and share a verifiable link, which she can send to clients in place of the screenshot. The badge depends on passing, so she first needs a score of 80% or higher on the 7-question quiz, which is listed as taking 5 minutes.